**Finance wants a cost forecast for Claude Mythos 5.1. Can I start from the token totals we logged on Claude Sonnet 4.6?**

No. Claude Sonnet 4.6 predates the tokenizer introduced with Claude Opus 4.7, and usage and billing on Claude Fable 5, 5.1 and 5.2 and Claude Mythos 5, 5.1 and 5.2 follow that newer tokenizer's counts. The same prompts come out roughly 30 percent larger, varying with content.

Whenever you migrate from a model before Claude Opus 4.7, discard the old numbers for two purposes: estimating cost and checking whether a prompt fits the context window. Run the prompts through the token counting endpoint again with the ID of the model you will use, here `"claude-mythos-5-1"`, or `"claude-fable-5-2"` for Claude Fable 5.2.